**Q: I added a `surfaces` object for `WebSearch` to `disabledBuiltinTools`, but some people still have search everywhere. What did I miss?**

Check versions first. In Claude Desktop on third-party (3P), an object entry such as `{ "tool": "WebSearch", "surfaces": ["claude"] }` requires Claude Desktop 19.9903.0 or later. An earlier version skips the object, so the tool stays on in every part of the app. Add objects only after your devices run that release.

The terminal is a second place to look. If developers sign in to your Enterprise Admin Console organization from Claude Code, Claude Code 2.1.358 and earlier in a terminal skip every object. Removing the tool there requires its plain name, `"WebSearch"`, and the plain name removes the tool everywhere.